A hand-built Claude Code status line takes three steps. Save your script, for example to `~/.claude/statusline.sh`. Make it executable so the shell can run it. Then point the `command` of the `statusLine` setting in `~/.claude/settings.json` to that script. Claude Code reloads settings automatically and runs the script as soon as you save the settings file.

```bash
chmod +x ~/.claude/statusline.sh
```

```json
{
  "statusLine": {
    "type": "command",
    "command": "~/.claude/statusline.sh"
  }
}
```